Nadia, a solo developer on the Max plan, has sketched twenty automated Claude Code jobs she would like to run each day. She wonders whether they eat into her normal allowance and whether there is a cap.

Both are true of Claude Code routines, the automations Anthropic launched in research preview on April 14, 2026 that run on a schedule, from an API call or in response to an event. Routines draw down subscription usage limits in the same way as interactive sessions. They also have daily limits: Pro users can run up to 5 routines per day, Max users up to 15, and Team and Enterprise users up to 25. Routines beyond these limits can be run with extra usage. Nadia's Max plan covers 15 a day, so the remaining five would need extra usage.